# Permission prompts for running code in Claude Code's Code Mode

Code Mode is an experimental Claude Code feature, off by default, in which Claude writes JavaScript that makes tool calls and Claude Code runs that code in your session. In auto mode, a classifier reviews each piece of code and not the individual tool calls inside it. Some situations still bring permission prompts for those individual calls.

**When auto mode asks about calls inside code.** The prompts follow from approving code yourself, and there are two routes to that:

1. The classifier blocked repeatedly, and you then approved the code by hand.
2. You approved the code because an `ask` rule, or a `PreToolUse` hook on `REPL`, brought it to you.

On either route, you can be asked about tool calls in the code you approved, and also about calls in earlier code that is still running.

**The countdown.** If no IDE is connected, such a prompt can carry a timer:

```text
Claude Code will automatically block this request in 1:59, to avoid holding up an unattended session
```

Letting the timer run out has two effects. The call in question is refused, and every later call that would have shown a countdown is refused with no prompt at all. Sending Claude a message brings the prompts back.

**Older versions ask more often.** Before v2.1.327, starting new code was a further trigger. Once Claude started new code, you could be asked about the remaining calls in code that was already running, even when the classifier had allowed the new code. Updating Claude Code to v2.1.327 or later reduces the number of these prompts.